The **Claude's connectors** tab in Claude Tag gives broad reach to the first credential added for a service. Once that credential is saved, it is on in every workspace and every channel. Jira & Confluence follows this rule like other services added there. An admin who wants the connector available in fewer places should check where a new connector applies before saving it.